**Q: Could someone show me a working curl command for re-enabling a disabled Claude API key? I keep wondering what JSON I'm supposed to send.**

You send no JSON. The Enable API Key endpoint in the beta organization API takes a POST request without a body, and the key's ID goes in the URL:

```bash
curl https://api.anthropic.com/v1/organizations/api_keys/$API_KEY_ID/enable \
    -X POST \
    -H 'Content-Length: 0' \
    -H 'anthropic-version: 2026-10-21' \
    -H "Authorization: Bearer $ANTHROPIC_API_KEY"
```

`$API_KEY_ID` is the ID of the key you want to turn back on, and `$ANTHROPIC_API_KEY` is the credential that authorizes the request as a bearer token. `Content-Length: 0` marks the empty body. On success the returned key has `status` set to `active`. Archived or expired keys can't be re-enabled, and a disabled Admin API key can be turned back on only in the Console.